No error, no progress: that is how an energy consultancy describes its meter-analysis agent in a new staging setup. The agent starts, fetches tariff details through an MCP tool, announces that it will crunch the readings, and then sits still.

The staging setup runs on a self-hosted Claude Managed Agents server, and the likely cause is a missing worker. Workers are deployed for a `self_hosted` environment and poll it for work. The server lets a session start even when no worker is present, and the session then stalls silently at the first call that needs one. The tariff lookup succeeded because MCP tools, like web tools, don't need a worker, so early progress proves nothing about whether one is running.

The fix is to keep a worker polling each environment, which includes staging as well as production.